An employment counsel is under pressure from her CEO to say whether the company should set up its own subsidiary abroad or hire through a provider. She hopes Claude will pick one. Step 2 of the `international-expansion` skill, in the employment-legal plugin of Anthropic's claude-for-legal repository, tells Claude otherwise: "Do not make this decision. Frame it with enough precision that the CFO and tax counsel can make it."

The choice is between an EOR (employer of record, a provider that employs the local hires) and a legal entity of the company's own. Claude is to work through the skill's trade-off factors against the intake answers and produce a structured framing document. The counsel takes that document, along with the questions the skill drafts for them, to the CFO and tax counsel, who decide.